**Q: I've done a few of these deals, and my sense is that a SaaS liability cap means little once the big indemnities are carved out. Does Anthropic's legal plugin see it the same way?**

Yes. The saas-msa-review skill in the claude-for-legal repository gives the example of a $100K cap paired with uncapped indemnity for data breach, IP and confidentiality, and calls it functionally uncapped for the claims that actually arise in SaaS disputes. It tells Claude to enumerate what sits above the cap (the carveouts, which are uncapped) and what sits below it (what is actually capped). Claude is then to assess whether that capped surface is meaningful or nominal given the particular vendor's risk profile.